**Comparing the Three Commands in Windsor.ai for Finance**

The Windsor.ai for Finance plugin for Claude includes three commands, each producing a different report from a different set of platforms.

| Command | What it reports | Platforms |
|---|---|---|
| `/mrr-report` | Monthly recurring revenue (MRR); new, expansion, contraction and churned MRR; active subscriptions | Stripe or Chargebee |
| `/overdue-invoices` | Unpaid and overdue invoices, by customer and age | QuickBooks or Xero |
| `/revenue-report` | Weekly gross revenue, refunds and net revenue, against the previous period | Stripe, PayPal, Braintree, Chargebee, QuickBooks or Xero |

Platform coverage is the clearest difference. Only `/revenue-report` names all six platforms. The other two name two platforms each, and those pairs do not overlap: `/mrr-report` draws on Stripe or Chargebee, while `/overdue-invoices` draws on QuickBooks or Xero. PayPal and Braintree appear only in the description of `/revenue-report`.

The reports also organize their figures differently. The revenue report is weekly and compares with the period before. The MRR report breaks recurring revenue into new, expansion, contraction and churned parts. The invoice report is arranged by customer and by age.

These commands cover part of what users can ask. The plugin's listing says users can ask Claude about revenue, refunds, fees, payouts, MRR and churn, unpaid and overdue invoices, and expenses by category. Fees, payouts and expenses by category are on that list although no command description mentions them.